# Claude for Life Sciences: an overview

Claude for Life Sciences is Anthropic's set of specialized capabilities that extends Claude for life sciences researchers and organizations. It links Claude to the data sources, tools and systems that teams rely on every day in R&D, clinical operations and regulatory affairs. The goal is to end the constant switching between platforms and to shorten timelines from discovery through approval, without giving up the rigor and traceability that this work demands.

## How Claude reaches the data

Two mechanisms provide the links: Model Context Protocol (MCP) connectors and desktop extensions. Both connect Claude directly to platforms and databases. A researcher asks a question in natural language, and the response comes back with source citations.

## Who can use it

An individual needs a Claude Pro, Claude Max or Claude Ultra account. A team gets access through Claude for Work. Questions about Claude for Life Sciences for enterprise are handled by Anthropic's Sales team.

## Common research and discovery uses

Six uses are typical:

1. **Data analysis and hypothesis generation** synthesizes data from multiple sources.
2. **Literature synthesis** draws on abstracts and full papers and includes citations.
3. **Protocol optimization** combines literature, successful existing protocols and experimental best practices.
4. **Single-cell data processing** includes automated identification of cell populations.
5. **Experimental design** produces designs informed by the literature.
6. **Figure work** covers both creating figures and interpreting them.